**Q: I work at a firm with lots of clients. Can the regulatory-legal plugin from claude-for-legal manage workspaces for different matters?**

Yes, through the matter workspace skill:

```
/regulatory-legal:matter-workspace
```

It manages matter workspaces and offers five options: new, list, switch, close and none. One condition applies. Anthropic's README for the Regulatory Counsel Plugin marks this skill as being for multi-client private practice only, so it suits a firm like yours that serves several clients, and it is not intended for setups outside multi-client private practice.